The auditor prompt for tier-3 review of a Claude eval, where one isolated model call examines each case in sets beyond a few hundred items, begins as follows:

```
You are auditing a single case from an evaluation suite. Given the prompt, the reference answer, and a description of how the grader decides pass/fail, flag any of the following. Be conservative - only flag when reasonably confident.
```

Below that opening, the template supplies the case's prompt, its reference answer and the grader's behaviour. Field names should be adapted to the eval's schema. Ask the user before running the audit, because it costs roughly one cheap-model call per case.